**Our company acquired another team, and they call Claude through their own account. They resumed one of our saved Claude Haiku 5.5 chats and got a normal response, so everything carried over, yes?**

A normal response doesn't prove that. Thinking blocks, which carry Claude Haiku 5.5's reasoning from earlier turns, work only in the account that produced them or in an account linked to it.

If the other team's account is linked to yours, the blocks work. If it isn't, the API dropped each block before the model received it, and the Messages API request succeeded without that reasoning. To keep the reasoning, replay each stored conversation through the account that produced it.